**InvokeModel or Converse? I'm starting a bedrock-runtime project where Claude writes very long documents that may need more than one request to finish.**

Choose InvokeModel. The feature you need is Resumable Messages, a beta in which the API pauses a long assistant turn and hands back a resumption token so that a later request continues the same turn. On Amazon Bedrock (bedrock-runtime), InvokeModel is the only way to use it, and Converse doesn't support it.

Check where the project will run as well, since Resumable Messages on bedrock-runtime are unavailable in AWS GovCloud. A supported model, such as Claude Sonnet 5.5 or Claude Opus 5.5, doesn't remove either restriction.